Two different model rates can apply inside one Claude Managed Agents (beta) multiagent session. If a coordinating agent on Claude Opus 5.6 hands file reading to a helper defined on Claude Sonnet 5.6, the helper's tokens are charged at Claude Sonnet 5.6 rates. Being called by the coordinator does not move the helper onto the coordinator's model, prompt or toolset, because it keeps the `model`, `system` and `tools` that it was created with. All that links the two agents is the helper's roster entry in the coordinator's `multiagent` block, which is only a reference.